**Q: If I edit the MCP servers we provide to everyone, do I need to tell the whole team to restart Claude Code?**

Not for interactive sessions. Running interactive Claude Code sessions apply edits to the `managedMcpServers` managed setting (v2.1.259 or later) as follows:

- **Adding a server:** it connects when the updated settings arrive, without a restart.
- **Changing an entry:** the sessions reconnect to that server with the new definition.
- **Removing a server:** a session disconnects it once it reads the changed settings.

Non-interactive runs are the exception for removals. A `claude -p` run keeps a removed server until that run ends, so a long script can still have the server after you delete its entry.